# Reference card: `advisor_tool_result_error`

**Applies to:** the advisor tool (type `advisor_20260301`) in the Claude Messages API, in beta under the `advisor-tool-2026-03-01` header on the Claude API, Claude Platform on AWS and Claude Models on Google Cloud (Anthropic managed). The tool lets a faster executor model consult a higher-intelligence advisor model mid-generation.

**Recognizing a failure.** A failed call still produces an `advisor_tool_result` block. The nested `content.type` marks it as a failure, and `error_code` says why:

```json
{
  "type": "advisor_tool_result",
  "tool_use_id": "srvtoolu_abc123",
  "content": {
    "type": "advisor_tool_result_error",
    "error_code": "overloaded"
  }
}
```

**The seven codes, grouped by cause**

*A ceiling was reached*

- `max_uses_exceeded`: the turn has spent the `max_uses` allowance on the tool definition. Any further advisor call in the same turn returns this code too.
- `prompt_too_long`: the transcript did not fit in the advisor model's context window.

*The advisor sub-inference was held back or ran out of time*

- `too_many_requests`: it was rate-limited.
- `overloaded`: it hit capacity limits.
- `execution_time_exceeded`: it timed out.

*The configured model*

- `model_not_found`: the advisor model named in the tool definition is not available.

*Everything else*

- `unavailable`: any advisor failure that the other six codes do not describe.

**Pairs that are easy to confuse.** `model_not_found` points at the configured model, while `unavailable` is the catch-all despite its similar-sounding name. `overloaded` concerns capacity, while `too_many_requests` concerns a rate limit. `prompt_too_long` is measured against the advisor's context window, since the advisor is the model reading the transcript in that sub-inference.